# Worked example: a receipt PDF with Claude Skills in Python

This example follows the Claude Cookbook's "Introduction to Claude Skills" notebook (October 14, 2025), whose default model is `claude-sonnet-4-6`. It uses the Anthropic Python SDK and beta features of the Claude API. The `pdf` skill is the Anthropic-provided skill for producing PDF documents.

**The prompt.** One line is enough, such as "Create a professional invoice PDF for $500 consulting services". A detailed prompt lists the content instead. The receipt below is deliberately simple so that the formatting stays clean.

**The request.** Here `client` is an `Anthropic` client.

```python
pdf_response = client.beta.messages.create(
    model="claude-sonnet-4-6",
    max_tokens=4096,
    container={"skills": [{"type": "anthropic", "skill_id": "pdf", "version": "latest"}]},
    tools=[{"type": "code_execution_20250825", "name": "code_execution"}],
    messages=[{"role": "user", "content": """Create a simple receipt PDF:
Product A: $50.00, Product B: $75.00, Product C: $25.00
Subtotal: $150.00, Tax (8%): $12.00, Total: $162.00
Use simple, clean formatting with clear sections."""}],
    betas=["code-execution-2025-08-25", "files-api-2025-04-14", "skills-2025-10-02"],
)
```

A simple document typically takes 1-2 minutes, and a Jupyter cell displays `[*]` while the call runs.

**The download.** Three helpers from the cookbook's own `file_utils` module handle the result. `extract_file_ids` finds the IDs of generated files, `download_all_files` saves them, and `print_download_summary` reports on the downloads. Each result carries `success`, `output_path` and `size`.

```python
from file_utils import download_all_files, extract_file_ids, print_download_summary

if extract_file_ids(pdf_response):
    results = download_all_files(client, pdf_response, output_dir="outputs", prefix="receipt_")
    print_download_summary(results)
    for result in results:
        if result["success"]:
            with open(result["output_path"], "rb") as f:
                print(f.read(5) == b"%PDF-")
```

The last lines are a basic validity check. They open the saved file in binary mode and compare its first 5 bytes with `b"%PDF-"`. A mismatch means that the file may not be a valid PDF.